Widening what a Claude Tag Bundle credential matches, for instance by putting a new host in `allowed_hosts` or swapping one host for another, requires the credential's secret in the same update. The same holds for editing an `auth` setting like `token_endpoint` or `scope`. If the secret is missing from such a request, the response is a `400` carrying the code `credential_auth_required`. This rule belongs to the Claude Tag API, a beta offered solely to Claude Enterprise organizations.